**Q: I keep seeing "Coinversa Pulse" in the Claude marketplace. What does it actually do?**

Coinversa Pulse is a plugin in the Claude marketplace that brings live trading data from Hyperliquid into Claude. The data spans crypto, stocks, gold and oil. Its purpose, as the listing puts it, is to let you "see what the best traders and whales are doing on Bitcoin, ETH, the S&P 500 and more." Once it is added, you ask Claude questions in plain language about those markets and about how strong traders are positioned in them. Everything it reports comes from trading on Hyperliquid, so that venue defines what the plugin can show you.